**Q: My prompt to Claude has grown to include a pile of pasted material, and the answers seem to mix things up. Is there an easy fix?**

Try adding XML tags. When a prompt holds a lot of content, Claude can sometimes struggle to work out which pieces of text belong together, or what a given section is supposed to represent. An XML tag is a label in angle brackets, with an opening form such as `<records>` and a closing form such as `</records>`, placed around a block of text. Wrapping each block this way gives the prompt structure with very little effort. The technique helps most when you are interpolating, meaning inserting through a template variable, large amounts of data into the prompt.